**A wildcard `rm` on a mounted drive still asks in Claude Code**

When Claude tries `rm -rf build/*` on a mounted drive path, Claude Code stops for approval in Manual mode even if an allow rule covers `rm`. The `*` in the target is the reason. Either accept the prompt to let the removal proceed, or ask Claude to spell out each path without a wildcard. Turning off the mounted drive prompt (reason `Dangerous rm operation on mounted drive path`) does not change this, so the wildcard prompt persists in sessions launched with `CLAUDE_CODE_DISABLE_MOUNTED_DRIVE_RM_PROMPT` set to `1`.